To run an agent in fast mode on Claude Managed Agents, a plain model ID string is not enough, since a string has nowhere to hold extra settings. The agent accepts an object in the same position, with the ID under `id`:

```json
{"name": "Quick fixer", "model": {"id": "claude-opus-5-5", "speed": "fast"}}
```

Fast mode applies only on a model that has it. Besides `speed`, the optional keys are `effort` and `inference_geo`. When none of the three is needed, the bare string works. Both forms are valid values of the required `model` field.